To save money, a startup's CTO limited the team's pull request risk question to two dollars per run. Small changes get answers, but large refactors come back with none. The setting is `cost` under `budget` in a custom classifier's `def.yml` in Claude Approvals, which is in public beta for Team and Enterprise organizations. With a `cost` under $5, a run on a large pull request can stop before it answers, and a rule's condition then reads `incomplete`. He can raise the value in whole US dollars, up to the maximum of `10`:

```yaml
budget: { cost: 5 }
```

He also shouldn't treat the number as an exact ceiling on charges. Approvals stops a run when its estimated spend reaches `cost`, and the actual bill can be higher.